A memory system that ran but had no login page shows how costly a late discovery can be. Its builder had told a coding agent that the side project required users, while leaving out that those users needed some way to sign in. Only after hours of iteration did the usage instructions, which called for a user token, expose the gap. More gets built on top before such a problem is found, he said, which makes late validation very expensive in AI workflows. The builder was David Loker of CodeRabbit, quoted by Anthropic on May 27, 2026.